**Classifying a `session.error` event by its retry status**

To classify a `session.error` event in Claude Managed Agents (beta header `managed-agents-2026-04-01`), check the type of its retry status: `retry_status`, or `RetryStatus` for C# and Go, or `retryStatus` for Java and PHP. That type alone doesn't say whether open scripts survive in a session with async tools, because certain errors of one type end the scripts and don't count as stops. When the type is `exhausted`, the event is called an `exhausted` error.